Tom's two-person security team opens each agent alert cold and spends the first stretch just working out what it refers to. The Foundation tier of automated response in Anthropic's Zero Trust for AI agents guide is alerting to security teams for investigation, with model-drafted triage context. Anomaly alerts are routed to security operations, but before a human sees one, a triage agent produces a structured disposition in three parts: query, think, report. Tom would therefore start from that drafted context instead of a bare signal. Organizations at this tier also establish response procedures for common alert types. Automatic containment, such as terminating sessions, is added at the Enterprise tier.